A systems integrator learns best from code that already runs. He has two jobs ahead of him on Windows: pulling unprocessed media data out of Zoom meetings, and recording meetings locally with Docker.

The zoom-meeting-sdk-windows skill, which belongs to the partner-built Zoom plugin in Anthropic's knowledge-work-plugins repository, points to a Zoom sample repository on GitHub for each job. For the first, it names meetingsdk-windows-raw-recording-sample, described as official raw data capture samples, at `https://github.com/zoom/meetingsdk-windows-raw-recording-sample`.

For the second, it names meetingsdk-windows-local-recording-sample, described as local recording with Docker. The address of that one differs from the listed name because it includes the word "container": `https://github.com/zoom/meetingsdk-windows-local-recording-container-sample`. Both repositories appear in the skill's table of samples for the Zoom Meeting SDK for Windows.